When an administrator installs a newer version of Claude Desktop on third-party (3P) on a Mac where the app is running, the user may land on a crash screen titled **Claude keeps crashing**. Tell that user to skip **Reload** and choose **Restart Claude**, which brings the app back on the version that was just installed. Reinstalling or using **Disable Hardware Acceleration**, as the screen proposes, is appropriate only if the same screen reappears once the app has restarted.